With an hour booked on the executive director's calendar, Andre, who administers Claude for a mentoring nonprofit, needs an agenda for turning loose opinions about AI into written rules. Claude Academy's nonprofit tutorial, which covers Team and Enterprise plans, has the admin work through six decisions with the policy's signer, and each decision becomes a short section of the AI use policy. The first is purpose: why the organization uses AI, framed around the time it gives staff back. Andre can adapt the example text from the fictional Riverbend Community Services: "Riverbend uses AI tools to give staff time back for the work only people can do. This policy exists so everyone knows what's encouraged, what's off-limits, and who to ask when something is unclear."